**Counting what an organization builds in Claude each day**

Priya runs internal tools at a logistics firm, and her director keeps asking what staff actually produce with Claude. So far she has polled team leads by chat and pasted their guesses into a spreadsheet.

The Claude API's Get Artifact Activity endpoint, `GET /v1/organizations/analytics/artifacts`, gives her real numbers. It reports the organization's artifact-creation activity for one day, broken out by MIME type. The response is the full (`artifact_type`, `is_shared`) cube, meaning counts for each combination of artifact type and shared status. The call needs an API key with the `read:analytics` scope.

```bash
curl -G https://api.anthropic.com/v1/organizations/analytics/artifacts \
    -H 'anthropic-version: 2026-10-21' \
    -H "Authorization: Bearer $ANTHROPIC_API_KEY" \
    -d 'date=2026-09-01'
```